**When does the 24-hour schema cache period start?**

*Claude structured outputs, ZDR. Schema is cached 24 hours from the first request, right? And is the prompt cached with it?*

No on both counts. Under the qualified zero data retention (ZDR) terms for structured outputs, the period of up to 24 hours is counted from the last time the schema was used, not the first. If a job sends the same invoice schema on Monday and again on Tuesday, the count runs from Tuesday's request.

The JSON schema, meaning the description of the shape that Claude's response has to follow, is the only part of the request that is cached under these terms. Prompts and Claude's outputs are not stored. One more condition belongs to the same terms: restrictions apply to Covered Models.